# Code review: eager input streaming for a file-writing tool

**Change under review.** A coding assistant on the Claude API turns on eager input streaming (fine-grained tool streaming) for a user-defined tool that writes files. The author shows file contents in a side panel as they arrive and overwrites the file on disk along the way.

**Comment 1: the feature fits.** File contents are long tool inputs, and this feature exists so that an application can show such an input while Claude is still generating it. The tool is user-defined, which is where eager input streaming applies.

**Comment 2: blocking.** The handler assumes the accumulated input always parses. Under eager input streaming it can be invalid JSON. Please handle that case ahead of tool execution, so a malformed input never reaches the write.

**Comment 3: blocking.** Early activity should be confined to things that can be taken back. The side panel qualifies, because it can be wiped. Overwriting the only copy of a file does not, so defer it.

**Comment 4: the benchmark measures the wrong thing.** The pull request reports only total duration and calls the result flat. That outcome is unsurprising: streaming and display levers mainly change how long a wait feels, and do less to its real length. Lead with the time until the user first sees anything. Report time to first text and time to finish alongside it, since display changes can make the answer itself land later.

**Comment 5: eval missing.** Run the quality eval before merging. A display-oriented change is tested the same way as any other latency change.